# Troubleshooting: Stopping and Resuming Claude Code Workflow Runs

These entries cover dynamic workflows in Claude Code, which are scripts that run many subagents in the background. You control a run from the `/workflows` view or by expanding its progress line in the task panel under the input box.

**The run is still in the task panel after I stopped it.**
Some of its agents' processes are still running, and the entry remains until none are. Stop the run a second time and Claude Code re-signals those processes.

**Claude Code refuses to resume.**
Resuming is blocked until the run's agents have exited. Once they have, open the run in `/workflows` and press `p`, which works for paused, stopped, and failed runs.

**The progress view's footer has no `p`.**
Ask Claude to relaunch the workflow with the same script.

**An agent that was halfway done began from scratch.**
This is expected. Agents still running when you stopped the whole run start over on resume. Stopping the entire run doesn't mark any agent as failed.

**I stopped one agent, and finished agents ran again afterward.**
Selecting a single agent in `/workflows` and pressing `x` counts as that agent failing. A failed agent runs again on resume, and completed agents that started after it failed can run again as well. An agent that fails at a usage limit is treated the same way.

**Claude can't start a workflow from my script file.**
The session must already be allowed to read the file. When the script lives outside the working directory, grant access first by adding its directory with `/add-dir` or with a Read allow rule, then ask again.